**Q: I'm new to payments on-call and reading through Anthropic's oncall-kit. How does its web shop example say you'd recognize a card-decline incident in the first place?**

Three signs are listed in the fictional card-declines triage reference in anthropics/oncall-kit, which describes a made-up web shop. The first is a decline rate above baseline on the "Payments SLO" dashboard. The second comes from the support side: reports of "card doesn't work" that cluster in time. The third is a dip in checkout conversion while traffic stays flat. These appear under the Symptoms heading, ahead of the ordered first checks that narrow down the cause.